Supported models for server-side fallback, the beta that retries a refused Claude request on another model, come from four families:

- Opus: `claude-opus-5-6`, `claude-opus-5-5`, `claude-opus-5`
- Sonnet: `claude-sonnet-5-6`, `claude-sonnet-5-5`
- Fable: `claude-fable-5-2`, `claude-fable-5-1`, `claude-fable-5`
- Mythos: `claude-mythos-5-2`, `claude-mythos-5-1`

Claude Haiku 5.5 is a model with no fallback models. A request that lists some for it gets this 400 error, and the remedy is to drop `fallbacks` and retry in the client:

```text
'{model}' does not support the `fallbacks` parameter.
```